Why would an invitation need a group-writing scope? In Claude Enterprise, roles are attached to groups, so putting someone in a group can hand them those roles' permissions. An Admin API invite can do exactly that: it may list groups, by IDs starting with `rbac_group_`, which the person receives upon accepting. For that reason the Enterprise Admin API key needs `write:rbac_groups` besides `write:members` whenever the optional `rbac_group_ids` field of `POST /v1/organizations/invites` isn't empty.